Alignment-based predictors take a multiple-sequence alignment as target-side input. A user of the Binder Gauntlet PD-L1 sample (anthropics/life-sciences) whose predictors include one of these has to build the alignment personally, ahead of the session, using the tooling that belongs to that predictor. According to the sample's README, no other step may need the network in the way this one may. `fetch-sample.sh` leaves the file out, and its place in the working folder is `target/Q9NZQ7.a3m`.